# Entering slides and picking comment targets as a screen reader user

Screen reader users working on a deck in Claude Slides or a design in Claude Design enter a slide or artboard with the same key as other keyboard users. That key, which also picks the thing to comment on, is Return (Enter on Windows). Pressing a button is the action with a second choice: Space works there as well as Return.